Turning weak legal summaries into training material for Claude takes four stages. You first identify errors by gathering summaries that fell short. Next you curate a dataset from those problem cases, including your own corrected versions. The third stage is the retraining itself, in which the model's weights and parameters change. Last, you improve iteratively, feeding in further failures as they appear. Together these stages make up the process of fine-tuning Claude, a capability that only Amazon Bedrock provides at the moment.